Priya builds a Linux bot for a tutoring company. It has joined a session and can list who is present, but she wants the actual picture from one particular tutor, and separately whatever that tutor is presenting on screen. She cannot find where per-person media lives.

In the Zoom Video SDK for Linux, that job belongs to user pipes. The video-sdk skill of the partner-built Zoom plugin in anthropics/knowledge-work-plugins places them at Level 4 of the SDK's singleton hierarchy, below the SDK object, the session and the user. A pipe is the object you subscribe to for one user's raw video or raw share data. Each user object offers two, and both have the same type, `IZoomVideoSDKRawDataPipe*`:

```cpp
IZoomVideoSDKRawDataPipe* videoPipe = user->GetVideoPipe();
IZoomVideoSDKRawDataPipe* sharePipe = user->GetSharePipe();
```

Priya gets the tutor's `IZoomVideoSDKUser*` from the session and calls whichever getter matches the stream she wants.